**Any data retention requirement for a Claude Platform workspace that uses CMEK?**

*Quick check before I choose which workspace gets the key.*

Yes. On Claude Platform, a workspace that has a customer-managed encryption key must retain data. Customer-managed encryption keys (CMEK) are keys you create in your own AWS KMS, Google Cloud KMS, or Azure Key Vault, which Anthropic uses to encrypt certain data at rest.

Settle the retention question before you attach anything, as an attached key can't be removed or replaced. Anthropic has separate guidance on CMEK, data retention, and zero data retention (ZDR), which covers using a key with ZDR and what Anthropic can preserve outside your key.